Two AWS resources cover pricing for Claude on Amazon Bedrock's `bedrock-runtime` endpoint, the endpoint that serves the `InvokeModel` and `Converse` APIs. The first, titled the Amazon Bedrock pricing page, lives on the main AWS site at https://aws.amazon.com/bedrock/pricing/. The second, the Bedrock pricing guide, belongs to the AWS documentation and sits in the Bedrock user guide at https://docs.aws.amazon.com/bedrock/latest/userguide/bedrock-pricing.html. AWS publishes both of them.